**Exercise: estimating the final cost of a capped Managed Agents session**

*Problem.* A Claude Managed Agents (beta) session has three threads and a budget of `"800"` ($8). So far it has run for 90 minutes, made 60 web searches, and used model tokens worth $7.276 at list price. The token figure is an assumption for this exercise.

**1. What is the list cost?** List cost sums tokens at each served model's list price, searches at $10 USD per 1,000, and running time at $0.08 USD per hour. Searches come to $0.60 and time to $0.12, which gives $7.996.

**2. The session reports a `list_cost` of 800 cents. Has it reached the cap?** It has not. Reported figures are rounded to the nearest cent and can be off by up to half a cent in either direction. Enforcement compares the unrounded $7.996, which is still below $8, so the next model request is admitted.

**3. That request pushes the total past $8. Is it cut off?** It runs to completion, because the cap is checked before each model request and never in the middle of one. Every thread then pauses ahead of its next request, and the recorded `list_cost` lands at or slightly beyond `max_list_cost`. The excess is normal behavior and not a billing error.

**4. How large can the excess be?** Model spend past the cap is at most one request per thread, so three requests here. Tool calls in those responses still run, and their searches and running time count as well. If $8 must not be exceeded, set the cap lower by that margin.